**Recording account state and customer type on a user profile**

*New to this! We have charities and city offices as customers, and some accounts are on hold. Can I note both things on a Claude API user profile?*

Both fit in the `external_user_details` object that you send to the beta Create User Profile endpoint, `POST /v1/user_profiles`. The `account_status` field is the status of the entity's account on your platform and takes `active`, `suspended` or `blocked`. The `entity_type` field says what kind of entity the profile represents: `individual`, `business`, `non_profit` or `government`.

```json
{
  "external_user_details": {
    "account_status": "suspended",
    "entity_type": "non_profit"
  }
}
```

Each field is optional. The object is not accepted under the legacy `user-profiles-2026-03-24` and `user-profiles-2026-08-18` beta headers.